The `/claude-api latency-optimize` command goes further than measurement. Part of the Claude API skill and run inside Claude Code, it tests changes that shorten the time an application waits for the Claude API. Those changes come with a condition: they reduce the wait without lowering output quality. The invocation in Claude Code is:

```
/claude-api latency-optimize
```

The command also measures where in the application the waiting happens.